Rebuilding a description of an owner's writing style on every run has two costs: it wears on the owner's patience, and it causes drift. To avoid both, Claude is directed to check the shared voice profile before drafting any outreach and, if one is already there, to reuse it and move on to the second step. This instruction opens the workflow of outreach-composer, the skill for prospect emails and follow-ups in Anthropic's Small Business plugin.